**Q: If I click "Allow anyway" on a flagged plugin in Claude Enterprise, is it cleared for good? And does it affect only me?**

Neither. When skill and plugin scanning blocks or warns about a skill or plugin and you select "Allow anyway," the approval covers only that version. Each new version gets scanned again.

The effect reaches beyond your own account, though. Allowing a version removes the scan's banner for everyone who has access to it, whether the result was a block or a warning, so your colleagues no longer see the caution. Allow a version only if you've reviewed it and trust where it came from.